`POST /v1/messages/count_tokens`, the Claude API's token counting endpoint, accepts the `compaction` parameter and ignores it. On `POST /v1/messages`, that optional parameter from the beta reference causes the conversation in `messages` to be summarized into a `compaction` block. The counting endpoint does no such summarizing, and the count it returns is for the conversation in `messages` as sent.